**Not back at the keyboard in time**

Hana runs a bakery and builds her ordering site with Claude Code between batches of bread. Twice now, a mid-session question closed before she returned, and the turn ended with `Claude stopped here because Fable 5.1 now requires usage credits.`

That question is the Fable usage-credits consent prompt, which confirms that continuing will bill usage credits. Claude Code gives her two ways forward, depending on what she wants.

If she'd prefer not to spend credits, she runs `/model` and switches to a model that doesn't bill usage credits.

If she wants to keep using Fable 5.1 and only needs more time to respond, she sets `dialogExpiry` to a longer value, or to `"never"`. For the turn that already stopped, she sends another prompt and answers the consent prompt when it reappears.